An energy-audit reporting product serves building operators from one Anthropic organization. Its product manager assumes that once a customer's application to Anthropic succeeds, zero data retention (ZDR) simply appears, with nothing needed on the vendor's side.

When end customers (a vendor's customers) apply to Anthropic directly, three things work together on Claude Platform. The vendor's Legacy ZDR arrangement provides ZDR. The Platform Zero Data Retention terms, once accepted, extend it to the Covered Models that they cover. Anthropic's approval sets which end customers can use ZDR on those models. So approval selects customers, while the arrangement and the terms belong to the vendor. The product manager's first check is whether the organization that serves end customers holds a Legacy ZDR arrangement. If it has none, the vendor asks its account team.